**I've written plenty of prompts already. I assume Anthropic's interactive tutorial is meant to be read start to finish rather than dipped into?**

That's right: Anthropic intends its Prompt Engineering Interactive Tutorial to be worked through in chapter order. The course, in the anthropics/courses GitHub repository, has 9 chapters, and every chapter pairs a lesson with a set of exercises. An appendix of even more advanced methods follows the ninth chapter. The starting point is `01_Basic Prompt Structure`. The structure is meant to give learners many chances to write and troubleshoot prompts themselves, and the chapters are grouped into Beginner, Intermediate and Advanced levels.